**Q:** The math-olympiad skill holds up Aletheia's write-ups as the standard. So it treats Aletheia's output as flawless?

**A:** No. The skill's reference file presentation_prompts.md, in Anthropic's claude-plugins-official repository, does take Aletheia's PDFs as its model: it calls them beautiful and says raw IMO output is not. But it also points out that the Erdős paper criticized Aletheia's own output, quoting it: "somewhat overkill; any f whose inverse is at most [X] would suffice, no need to take the double exponential." The complaint is that a double exponential was used where a weaker condition was enough. The file presents that as the kind of excess its presentation pass, the rewrite of a proof after it has been verified, is meant to remove.